**Q: How are the eight trends in Anthropic's 2026 Agentic Coding Trends Report grouped?**

They fall into three categories. Foundation trends change how development happens. Capability trends expand what agents accomplish. Impact trends affect business outcomes. Anthropic described this grouping in its January 21, 2026 article, "Eight trends defining how software gets built in 2026," which introduced the report. All eight trends were Anthropic's predictions about what would define agentic coding, or building software with AI coding agents, in 2026. The three labels cover the development process, the abilities of the agents, and the results for a business.